A utilization review supervisor wants to see how long her team's cases took last month and how confident each AI-assisted review was. She asks where those details are kept for each request.

They sit in the `audit` object of `waypoints/decision.json`, the final decision record written by the Decision & Notification subskill of the Prior Authorization Review Skill in Anthropic's anthropics/healthcare repository. The template is:

```json
  "audit": {
    "reviewed_by": "AI-Assisted Review",
    "review_date": "...",
    "turnaround_hours": float,
    "confidence": "HIGH/MEDIUM/LOW",
    "auto_approved": true/false
  },
```

For timing, she can read `turnaround_hours`, which is a float, alongside `review_date`. For confidence, the `confidence` field takes HIGH, MEDIUM or LOW. The `reviewed_by` field is recorded as "AI-Assisted Review", and `auto_approved` is a true/false flag. The skill still requires appropriate professionals to review and confirm all AI-generated recommendations before they become final.